A retailer is forming a new merchandising team, and the identity engineer wants its people collected in one group for access purposes. He also expects to change that group later, and he automates such work in Go.

RBAC (role-based access control) groups are handled by beta methods in the Anthropic Go SDK. `client.Beta.Organization.RBACGroups.New` creates a group with POST /v1/organizations/rbac_groups. `client.Beta.Organization.RBACGroups.Update` changes an existing one, also with POST, at /v1/organizations/rbac_groups/{rbac_group_id}, and it takes the group ID as a string before the body.

```go
// client: the SDK client; ctx: a context.Context
// newBody: anthropic.BetaOrganizationRBACGroupNewParams
group, err := client.Beta.Organization.RBACGroups.New(ctx, newBody)

// updateBody: anthropic.BetaOrganizationRBACGroupUpdateParams
group, err = client.Beta.Organization.RBACGroups.Update(ctx, rbacGroupID, updateBody)
```

Both methods return `(*anthropic.BetaRBACGroup, error)`, which is why the same `group` variable holds either result.